**Q: Using the Anthropic Python SDK, how do I see why Claude Sonnet 5.5 refused my request? Is there a status field on the response that I should check?**

You get an exception, not a response object. A rejected thinking configuration or an oversized prompt makes `client.messages.create(...)` raise, and you can catch that with `try` / `except Exception as e`:

```python
import anthropic

client = anthropic.Anthropic()

try:
    client.messages.create(
        model="claude-sonnet-5-5",
        max_tokens=4000,
        thinking={"type": "enabled", "budget_tokens": 1024},
        messages=[{"role": "user", "content": "Explain quantum computing."}],
    )
except Exception as e:
    print(e)
```

The printed text shows the error code (400), an error object with `type` and `message`, and a `request_id`. This example uses the legacy `budget_tokens` form that Claude Sonnet 5.5 doesn't accept, so `type` is `invalid_request_error` and `message` says that `"thinking.type.enabled"` is not supported for this model. An oversized prompt gives the same `type` with a "prompt is too long" message.